**Q: My manager wants a forecast story for our 1:1. Can the sales plugin from Anthropic's knowledge-work-plugins repository write that, and what do I type?**

Yes, the `forecast` skill does this. It writes the commit, best-case and pipeline narrative for a forecast call or a 1:1 with your manager. A plain request is enough to trigger it:

```
Write my forecast for this quarter
```

The skill reads your open opportunities, or an uploaded pipeline export if you supply one instead. Besides the commit, best-case and pipeline story, the write-up covers what changed and where the risk is.